A cybersecurity training company has a quiz generator in Go and an admin panel in PHP. Both should hand a declined Claude request to a second model automatically. Before wiring this up, the team asks which call path the requests must take.

The answer is the beta Messages client. The Anthropic SDK's refusal-fallback middleware, a built-in hook that resends a declined request to a fallback model, acts on requests sent through it that come back with `stop_reason: "refusal"`. The spelling varies by language:

- `client.beta.messages` by default
- `client.Beta.Messages` in Go and C#
- `client.beta().messages()` in Java
- `$client->beta->messages` in PHP

The quiz generator uses `client.Beta.Messages` and the panel uses `$client->beta->messages`. Each must also register the middleware, because it does not run otherwise. On streaming requests it can still return a refusal without resending.